**Comparing the tool groups of the Lawstronaut MCP server**

The Lawstronaut plugin in the Claude marketplace links Claude to the Lawstronaut MCP, a Model Context Protocol server for legal data that its listing calls fast and developer-friendly. The listing names fifteen tools. It gives their names without describing their parameters, and the names sort into three groups by prefix.

| Group | Count | Tool names |
|---|---|---|
| Names starting with `list_` | 10 | `list_jurisdictions`, `list_portals`, `list_domains`, `list_subdomains`, `list_categories`, `list_subcategories`, `list_law_types`, `list_authority_types`, `list_issuing_authorities`, `list_documents` |
| Names starting with `get_` | 4 | `get_document_text`, `get_markdown`, `get_document_with_version`, `get_source_url` |
| Other | 1 | `horizon_scan` |

Listing tools make up two thirds of the set. Two pairs among them have parent and child names: `list_domains` goes with `list_subdomains`, and `list_categories` goes with `list_subcategories`. Two others refer to authorities, namely `list_authority_types` and `list_issuing_authorities`.

The `get_` group is smaller. Its names refer to a document's text, to Markdown, to a document with a version, and to a source URL. The fifteenth tool, `horizon_scan`, is the only one with neither prefix.

Lawstronaut's listing makes three claims about the data that these tools work with. The legal data is continuously updated, so it stays up to date as the law changes. Jurisdictional coverage is described as comprehensive. Every result is said to be traceable back to its official source.